**Azure Key Vault + Claude Platform CMEK: exact field names, and whose tenant ID?**

The tenant ID is the vault's. For a customer-managed encryption key (CMEK) kept in Azure Key Vault, the Admin API's `provider_config` takes `"type": "azure"` and three further fields. `vault_uri` is the vault address, in the form `https://<your-vault-name>.vault.azure.net/`. `key_name` is the name of the key. `tenant_id` is the tenant ID of that vault. In Python:

```python
import anthropic

client = anthropic.Anthropic()

external_key = client.organization.external_keys.create(
    display_name="<friendly-name>",
    geo="us",
    provider_config={
        "type": "azure",
        "vault_uri": "https://<your-vault-name>.vault.azure.net/",
        "key_name": "<your-key-name>",
        "tenant_id": "<your-tenant-id>",
    },
)
```

Google Cloud keys also use a field called `key_name`, but there it holds a full resource name, so don't reuse that format for Azure.